Logins at Marcus's game studio fail because the proxy won't tunnel to numeric addresses, and he can't empty `NO_PROXY`. On v2.1.331 or later, the Claude apps gateway can pass the proxy the identity provider's (IdP's) hostnames. He sets this in `gateway.yaml`:

```yaml
oidc:
  use_proxy: true
```

and this in the gateway's environment:

```bash
export CLAUDE_GATEWAY_IDP_CONNECT_BY_HOSTNAME=1
```

Two more rules apply. The hosts named in the IdP's discovery document must stay out of `NO_PROXY` and `no_proxy`. Each proxied IdP URL must use `https`, as an `http://` one fails with `ECONNREFUSED_SSRF`.

With the variable set, the gateway no longer checks the address behind a proxied IdP hostname. Marcus therefore allows the IdP's hosts in the proxy and makes it refuse any name resolving to a loopback, unspecified (`0.0.0.0`), link-local, or cloud metadata address.